# Incident walkthrough: a session was deleted and its disk remained

An operator of self-hosted Claude Managed Agents on Amazon EKS deleted a session without archiving it, and an hour later its volume still existed. By chart default, that volume is 10 GiB, holds `/workspace`, and survives the session's pod so that the next message finds its files.

**Expected timing.** The dispatcher, which polls the server and assigns sandbox pods, usually frees a volume within 20 minutes of a deletion. Archiving after the turn ends, or an error that ends the session, usually takes about 5 minutes. An hour was too long.

**First suspects.** No volumes are freed while the dispatcher can't reach the server or while the server refuses its environment key. The operator ruled out both.

**Locating the session.**

```bash
kubectl -n cma logs deployment/cma-dispatcher --since=6m \
  | grep "could not check the claim's session" | grep "403 Forbidden"
```

A line showed the ID after `session_id`. These lines are written every 5 minutes, so a missing session calls for one retry after that wait, then `kubectl -n cma get sandboxclaims -l anthropic.com/session-id=<session-id>`. An empty list there means the volume is gone.

**Confirming.** With the port forwarded and `ANTHROPIC_API_KEY` set:

```bash
ant --base-url http://127.0.0.1:8400 beta:sessions retrieve --session-id <session-id>
```

The answer was `404 Not Found` with `Session not found`. Had a session printed, it would not have been deleted, and the operator would have stopped.

**Removing the owner object.**

```bash
kubectl -n cma delete sandboxclaims -l anthropic.com/session-id=<session-id>
```

The resource is `sandboxclaims` because the cluster isn't GKE, where it is `sandboxes`. The session's files went with it. Under a storage class with the `Retain` reclaim policy, the disk and files would have outlasted this deletion, and even an uninstall.